`.iter_bytes()`, `.iter_text()`, and `.iter_lines()` read an HTTP response body in pieces after a call made through `.with_streaming_response` in the Anthropic Python SDK. `.read()`, `.text()`, and `.json()` read it all at once, and `.parse()` returns the object that the API method returns. With `.with_streaming_response`, the body stays unread until you call a method such as one of these.

```python
with client.messages.with_streaming_response.create(
    max_tokens=1024,
    messages=[{"role": "user", "content": "Hello, Claude"}],
    model="claude-opus-5-6",
) as response:
    message = response.parse()
    print(message.content)
```